`SessionEndHookInput` is the input for the `SessionEnd` hook event in the TypeScript Agent SDK (`@anthropic-ai/claude-agent-sdk`). Apart from the event name and the fields inherited from `BaseHookInput`, such as `session_id`, `transcript_path` and `cwd`, it adds a single required field, `reason`. The type of `reason` is `ExitReason`, a string taken from the `EXIT_REASONS` array.

```typescript
type SessionEndHookInput = BaseHookInput & {
  hook_event_name: "SessionEnd";
  reason: ExitReason; // String from EXIT_REASONS array
};
```